Federation rules in Claude Workload Identity Federation (WIF) match incoming tokens and target a service account. For a token from AWS STS, the rule checks two values. One is the audience that the workload passed to `GetWebIdentityToken`, which is `https://api.anthropic.com`. The other is the `sub` claim, which holds the calling role's ARN in the form `arn:aws:iam::<account>:role/<role-name>`.